**Q: What's `ttlMs` in MCP results? Seconds or milliseconds?**

Milliseconds. In the Model Context Protocol 2026-07-28 schema, `ttlMs` is a number that a server sends as a hint for how long the client MAY cache the response before re-fetching it. Its semantics are analogous to the max-age directive of HTTP `Cache-Control`.

The field is inherited from `CacheableResult` and is required on `ReadResourceResult` (the result of `resources/read`) and on `ListResourceTemplatesResult` (the result of `resources/templates/list`). A resource read carrying `"ttlMs": 60000` may be cached for one minute, while a template list carrying `"ttlMs": 3600000` may be cached for one hour. Because the wording is MAY, caching is permitted for the client and is not an obligation.